**Q: We run an internal MCP server on our private network, with no exposure to the internet. We're on Claude Enterprise. What are our options for connecting it?**

See whether an MCP tunnel fits your setup. A custom connector, which is a remote Model Context Protocol (MCP) server added to Claude by URL, normally has to be reachable from the public internet on port 443, because Claude connects from Anthropic's infrastructure. A server that lives only inside your private network doesn't meet that requirement, and MCP tunnels are the option to evaluate for that case if you're on an Enterprise plan. A server that's simply behind a firewall is handled differently: there you allow the outbound ranges on Anthropic's IP addresses page.